**`canStartRecording()` and raw audio in the Zoom plugin's navigation example**

`canStartRecording()` is the permission check that the Zoom plugin's navigation example for the Zoom Video SDK for Linux runs on the recording helper. Only when it returns `ZoomVideoSDKErrors_Success` does the example call `startCloudRecording()`. The same example also works with the audio helper, calling `startAudio()` and then `subscribe()` to get raw audio callbacks.

```cpp
IZoomVideoSDKAudioHelper* audio = sdk->getAudioHelper();
audio->startAudio();
audio->subscribe();  // For raw audio callbacks

IZoomVideoSDKRecordingHelper* rec = sdk->getRecordingHelper();
if (rec->canStartRecording() == ZoomVideoSDKErrors_Success) {
    rec->startCloudRecording();
}
```